Auto-allow is a sandbox mode in Claude Code's Bash sandboxing, the feature that runs Claude's shell commands under operating system limits. When you turn auto-allow on, it approves most sandboxed Bash commands on your behalf, which means fewer permission prompts appear. It covers most of those commands rather than all of them. Sandbox modes are chosen by running `/sandbox` in Claude Code.